**What to store so a Claude conversation can continue later**

A 400 error can appear when an application reloads a Claude API conversation with a different system prompt, tool list, or message history. On preserved thinking models like Claude Sonnet 5.5, such changes can make later thinking blocks invalid, and the request then fails the prefix check, which tests what came before the thinking. Keeping an exact record of sent and received content avoids this. Replay `system`, `tools`, and prior `messages` unchanged, because resuming a conversation is treated as an ordinary next request.